Tomasz has taken over the archive of a family-run plumbing business. The boxes hold printed invoices, price tables and job sheets filled in by hand, and several contracts exist in more than one edition.

PaperOffice's plugin in the Claude marketplace covers three parts of that work. According to PaperOffice, Claude can import documents into the PaperOffice account and classify them. It can run what PaperOffice calls AI-OCR, text recognition from scanned pages, on print, tables and handwriting, which matches all three kinds of paper Tomasz has. It can also manage versions of documents, which applies to his revised contracts.

One of the tools shown in the plugin's listing is named po_aiocr_analyze. Once the business's PaperOffice account is connected, Claude does this work in place, and the files stay in PaperOffice.